**`allowed_callers` as the switch for testing programmatic tool calling**

`allowed_callers` is the tool field that opens a tool to programmatic tool calling, in which Claude invokes it from code (code execution version `code_execution_20260120` or later, Claude API). Enabling the feature adds a small fixed overhead for container startup and script generation. In exchange it can save heavily on tool-result tokens and model round trips. Workload shape decides whether the exchange is worthwhile. If the answer is unclear, measure billed input tokens with and without `allowed_callers` on a representative sample of traffic before a broad rollout.